**Worked example: shutting down and resuming Claude Code agent teams**

Priya uses Claude Code's experimental agent teams, where a lead session coordinates several teammate sessions. On Monday she starts the lead outside tmux with split panes.

At the end of the day she shuts the team down, and one teammate takes a while to go. That delay is a known limitation: teammates finish their current request or tool call before shutting down.

After the lead's session ends, she suspects that teammates are still running. Had she started the lead inside tmux, she would close their panes in her own tmux window. Because she started it outside, the panes live in a `claude-swarm` session on a separate tmux server that needs the `-L` flag. She lists the sockets:

```bash
ls "${TMUX_TMPDIR:-/tmp}/tmux-$(id -u)/"
```

Two names appear, `claude-swarm-41873` and `claude-swarm-52210`. The numbers are the process IDs of the leads, so she checks both:

```bash
ps -p 41873
ps -p 52210
```

The second command lists a process, so she skips that socket to avoid ending a running team. The first prints only a header line, so she proceeds:

```bash
tmux -L claude-swarm-41873 kill-session -t claude-swarm
```

Output of `no server running` would have told her the session was already gone.

On Tuesday she runs a team in in-process mode, exits at lunch, and resumes later. Exiting and resuming leaves in-process teammates stopped. The lead can't reach her test-writing teammate, so she tells it to spawn a new one.